A workload that ran without thinking on an earlier model needs a different setup on Claude Sonnet 5.6. No effort level accepts a request that turns thinking off: a thinking type of `"disabled"` gets a 400 error, and so does `"between_tools"`. The migration path is to start from `low` effort and send no `thinking` field at all (C# and Go name it `Thinking`). In the Python SDK, the argument to pass to `client.messages.create` is:

```python
output_config={"effort": "low"}
```